**Session status events in Managed Agents**

The `session.status_*` events report the state of a Managed Agents session on the beta Claude API's event stream:

- `session.status_running`: the session is actively running and the agent is working.
- `session.status_idle`: the agent has paused and is awaiting user input.
- `session.status_rescheduled`: the session is recovering from an error state and is rescheduled for execution.
- `session.status_terminated`: the session has ended, because of either an error or completion.

A separate event, `BetaManagedAgentsSessionErrorEvent`, indicates that a problem occurred during session execution.